An agent for a travel-booking site queries a dozen hotel searches to find three rooms under a traveler's price limit. Every search returns a long result that lands in the conversation, although only a few lines matter. The developer has started writing custom glue to discard results between calls.

Programmatic tool calling on Claude Platform covers this case. It lets Claude run several tool calls from code, so that only the filtered result enters the context. For the hotel agent, Claude's code makes the searches and filters them by price, and the context receives the short list in place of a dozen full responses.

The reported result for programmatic tool calling is 24% fewer input tokens on agentic search benchmarks, with a higher score. Token-trimming levers interact with the prompt cache and with each other, so the developer judges the change by its net effect on the booking agent's cost.